The Development Partner Program, Anthropic's optional data-sharing program for eligible organizations, has a narrow scope. Only Claude Code input and output tokens from the first-party Claude API are provided to Anthropic under it. When an enrolled organization uses Anthropic's commercial products, the sharing does not extend to the Claude apps, and it does not cover API calls that are unrelated to Claude Code.